**A conversation about locating tiny checkboxes in a PDF with Claude**

**Priya:** I have equipment inspection reports as PDFs, and I need the position of every checkbox. Is Claude suited to that?

**Tomás:** Locating and labeling parts of an image is something Claude does. It returns bounding boxes for form fields, tables, chart elements and UI components, which is what form extraction and OCR pipelines rely on. How are you sending the pages?

**Priya:** Directly through the Claude API's PDF support.

**Tomás:** That causes trouble for positions. The server rasterizes each page, turning it into pixels at dimensions you have no say over. Without control of those dimensions, you can't reliably map the returned numbers back to the page.

**Priya:** What do I do instead?

**Tomás:** Render the pages to images on your side, then resize them to the size Claude would choose for your model before uploading. The coordinates will then describe the image you hold.

**Priya:** The checkboxes are very small. Does shrinking hurt?

**Tomás:** It does, because small elements lose precision in a downscaled image. One fix is a model on the high-resolution tier. The other is to cut out the area with the checkboxes and send only that crop. Remember to add the crop's origin afterward. If the crop starts at `(600, 900)` and Claude reports `(35, 48)`, the position on the page image is `(635, 948)`.

**Priya:** Then I can run the whole archive?

**Tomás:** Look at some results first. There are limits to Claude's spatial reasoning. Write the coordinate format you expect into the prompt, draw the boxes on a few pages, and check them visually before scaling up.